Slow tasks on a laptop with 8 GB of memory or less can come from the virtual machine that Claude Desktop on third-party (3P) runs locally for tasks, the work Claude does with files and tools on the device. The virtual machine can start on such hardware, yet it takes as much as 4 GB while running. The memory requirement therefore lists 16 GB as recommended and 8 GB as the minimum, for macOS, Windows and Linux (beta) alike.